**Q: How should my code recognize that the Claude API paused for compaction?**

Scan the response content for the block itself. With threshold compaction (beta, header `compact-2026-01-12`) and `pause_after_compaction` set to `True` in the `compact_20260112` edit, a paused response contains a block whose `type` is `"compaction"`. In Python:

```python
compaction_block = next(
    (block for block in response.content if block.type == "compaction"), None
)
```

If `compaction_block` is not `None`, the request reached the trigger.

The stop reason looks like a convenient signal, but it misses a case. When the summary was blocked, `stop_reason` reads `"refusal"` rather than `"compaction"`, so code that branches only on `stop_reason` would overlook that pause. After finding the block, check its `content` as well, because it is `None` when no summary was produced.